**Q: Experienced with tool loops, and my rule is that every `tool_use` gets a `tool_result`. Any exception when the model changes mid-stream?**

Yes, one. Under server-side fallback on the Claude API (beta, `server-side-fallback-2026-07-01`), a refusal partway through a stream puts a `fallback` block where another model takes over. When you return that assistant turn, omit any `tool_use` block located before the last `fallback` block, and send no `tool_result` for it.

Server tools follow a separate rule. A `server_tool_use` block before the last `fallback` block goes back together with its result; if it has no result, leave it out. Blocks after the last `fallback` block are all kept, including tool calls that the fallback model made.